Booking an independent hotel, an apartment or a villa directly with the property, after checking live availability, is the purpose of one plugin in the Claude marketplace. Under this arrangement the payment goes from the traveller to the property itself. The searching and booking are done through an MCP server from iQuota, which is also the developer that made the plugin. Its name in the marketplace is iQuota Hotels.